To have Claude read a webpage from a Python program and print each message of the run, start with a browser driver from a provider. That driver operates the browser, and a `with` statement scopes its lifetime. The loop itself comes from the Anthropic SDK's `tool_runner`, used here with the beta browser toolset on the Claude API:

```python
from anthropic import Anthropic
from example_browser_provider import ExampleBrowser  # placeholder

client = Anthropic()
with ExampleBrowser() as browser:
    runner = client.beta.messages.tool_runner(
        model="claude-opus-5-6",
        max_tokens=1024,
        tools=[browser],
        messages=[{"role": "user", "content": "Visit example.com and summarize the page."}],
    )
    for message in runner:
        print(message)
```

Swap the placeholder package and class for real ones, set up as your provider describes.